**Q: A colleague told me the Plaud plugin for Claude only hands back raw transcripts of recordings. Is that all it does?**

No, reading transcripts is one of five activities named in the Plaud plugin's listing on the Claude marketplace. According to that listing, you can browse your library of Plaud voice recordings, read transcripts, get AI summaries, extract action items and draft follow-up emails. The listing says all of this happens "through natural conversation," meaning you ask Claude in ordinary language. For example, after a recorded meeting you could ask for a summary, then for the action items, and then for a draft follow-up email.